**When an MCP agent writes a script to call tools, does all the data still pass through the model?**

No. In MCP programmatic tool calling (also called code mode), the model writes code that runs in a sandbox. Each function call in that code is intercepted and routed to the appropriate MCP server through the host, which acts as a broker. Suppose a script reads error logs from one server and files tickets on another. The log entries and ticket creation move between the servers without entering the model's context. Only the sandbox's output comes back, which can be one summary line:

```typescript
console.log(
  `Filed ${uniqueErrors.size} tickets from ${logs.entries.length} error logs`,
);
```

Here `logs.entries` holds the fetched logs and `uniqueErrors` the deduplicated errors.